Someone who wants an icon, a logo, a freeform drawing or an artistic design out of an AI conversation can look to SVG code as the starting point. The Claude marketplace listing for Goodnotes claims that it builds custom vector graphics and illustrations from that code, and it lists a tool called `draw_svg_image` alongside two others.